**Porting memo: moving admin scripts to Claude Models on Google Cloud (Anthropic managed)**

Our scripts were written against the Claude Admin API in a Claude Console organization. This memo records what each one needs on Claude Models on Google Cloud (Anthropic managed).

**Change for all scripts.** Requests go to the platform's organization-level base URL. They carry the platform's credentials, which replace the standard Admin API credentials such as the Console Admin API key. Claude Platform on AWS follows the same rule with its own base URL and credentials.

| Script | Outcome on Google Cloud |
| --- | --- |
| Workspace provisioning | Ports. Create, get, list, update and archive are callable on `/v1/organizations/workspaces`. |
| Spend summary | Ports. It calls `/v1/organizations/analytics/usage` and `/v1/organizations/analytics/cost` of the Usage and Cost Analytics API, which is in beta. |
| Old usage export | Ports. `/v1/organizations/usage_report/messages` is callable. It belongs to the Usage and Cost API, the legacy API for usage and cost data, and only its usage endpoint is listed for this platform. |
| Limit tuner | Ports in part. The Rate Limits API can read organization and workspace limits and set workspace limits, but the endpoints listed for Google Cloud are the reads: `GET /v1/organizations/rate_limits` and `GET /v1/organizations/workspaces/{workspace_id}/rate_limits`. |
| Adoption dashboard | Not listed. It relies on the Claude Code Analytics API, which monitors developer productivity and Claude Code adoption. |

**Callable, with no script yet.** The external key endpoints for customer-managed encryption keys (CMEK) offer create, get, list, update and delete on `/v1/organizations/external_keys`. The telemetry destinations API sends OpenTelemetry traces to an observability platform.